A contractor cleaning up a retailer's cloud setup tried to remove a bucket registered with the Claude API and got a 400 back. The bucket's status was `draining`. He assumes that the error means nothing happened.

That assumption can be wrong. In the Claude API's External Storage beta, a 400 from Delete External Storage on `draining` storage can mean that this very delete started a removal, and that removal can't be undone. To find out, he gets the storage:

```
GET /v1/organizations/external_storage/{external_storage_id}
```

He then reads `status.removal_started`. If it is true, the removal has begun, and he finishes it by deleting the storage again later:

```
DELETE /v1/organizations/external_storage/{external_storage_id}
```